Before rewriting the prompt for a Claude-based chess-coaching app, a developer sorts the baseline eval results and sees a group of endgame explanations at the bottom. His instinct is to start fixing whatever those scores point to.

The `/claude-api hillclimb` workflow puts a grading spot-check first. For a handful of the lowest-scoring baseline cases, he reads three things side by side: the model's actual output, the reasoning of the judge that graded it, and the expected value. The reading answers two questions. Did the judge grade fairly? Is the ground truth, the answer treated as right, actually correct?

The check happens before round 1 because a wrong rubric or expected value sends every round after a measurement error. If he finds one, he fixes it and re-runs the judge on the stored transcripts.